**Claude.ai skill sharing update types**

`claude_ai_skill_sharing_enabled`, `claude_ai_skill_sharing_org_enabled` and `claude_ai_skill_sharing_group_enabled` can appear in the `updates` array of a Compliance API `ClaudeOrganizationSettingsUpdated` activity. They record changes to the Claude.ai skill sharing setting, the organization-wide skill sharing setting and the group-based skill sharing setting respectively. Each has `current_value` and `previous_value` fields that are boolean or null.

```json
{
  "type": "claude_ai_skill_sharing_group_enabled",
  "current_value": true,
  "previous_value": null
}
```